**Q: Can I tell from a Server Card which MCP capabilities or extensions a server supports?**

Not in the initial format. As accepted in SEP-2127 (Final, created 2026-01-21), an MCP Server Card, the static pre-connection description of a remote Model Context Protocol server, does not advertise MCP capabilities or extension support.

Capabilities and extensions describe negotiated runtime behavior. They can depend on the client, the identity, the configuration and the deployment state, so a fixed claim in a static file may not match what a given connection gets. They remain available through live protocol negotiation, which is where your client should read them. A future revision can add such fields once it defines how static claims relate to runtime variants.